**Can an agent's own list open a domain the organization excludes?**

It cannot. Take a Claude Managed Agents agent (beta header `managed-agents-2026-04-01`) with `arxiv.org` in `allowed_domains` on both web tools, in an organization whose search and fetch restrictions exclude that domain. Its `web_search` calls deliver no results from `arxiv.org`, and a `web_fetch` call for a page there comes back as an error result. The reverse also holds: organization approval does not help when the agent's list excludes a host. The organization's side is set on the Claude Console's Capabilities page.